File bytes on Claude Platform on AWS are within reach of a read-only principal, which can do more than list what exists. The reason is that the download route, `GET /v1/files/{id}/content`, and the metadata route, `GET /v1/files/{id}`, are governed by a single AWS IAM action named `GetFile`. Uploading is granted apart from that: `POST /v1/files` is checked against `CreateFile`. Both names take the `aws-external-anthropic` prefix in a policy.